**What Claude's context window can contain**

Claude's context window can hold six kinds of content. The system prompt comes from Anthropic, and global instructions come from the user. Memory notes are written by Claude if memory is turned on. Files from a folder, written by the user and Claude, are read when a task needs them, though a Claude project's files can all be read in every chat. A skill's instructions load when the skill is triggered. The sixth item is the user's message, which comes after the standing instructions.